**Q: I don't get how Claude can send requests into our network through a Claude Enterprise MCP tunnel. Who dials whom?**

Your side dials. The tunnel client (`tunnel-client`) inside your network connects out to Anthropic and stays connected. When a member uses the connector in claude.ai, Claude's request arrives at the tunnel client in encrypted form, and the client passes it on, still encrypted, to the proxy (`mcp-proxy`). The proxy decrypts the request, finds the route that matches it and forwards it to your Model Context Protocol (MCP) server.

The answer retraces those steps. The MCP server replies to the proxy, and the encrypted response goes from the proxy to the tunnel client and back to Claude at Anthropic.